**Q: Intuit Credit Karma plugin for Claude: only one tool, right?**

Right, going by its Claude marketplace listing. Under the "Tools" heading, the Intuit Credit Karma page names a single entry, `get_credit_factors`. The name lines up with what the listing describes the plugin as providing: a breakdown of the key factors affecting a user's credit score, such as payment history, credit utilization and new credit inquiries, along with how the user is rated on each factor. No other tool name appears on the listing, whose tagline is "Credit score factors & insights."